**Caching the `system` parameter in the Anthropic Python SDK**

The `system` parameter of `client.messages.create` accepts a list of text blocks, and a block can carry `cache_control` to enable prompt caching for it. The Claude Cookbook prompt caching tutorial (August 14, 2024) cached a large system prompt this way. Here `MODEL_NAME` is `"claude-sonnet-4-5"`, `system_message` holds the text of Pride and Prejudice, and `conversation_history.get_turns()` returns the list of conversation messages:

```python
response = client.messages.create(
    model=MODEL_NAME,
    max_tokens=300,
    system=[
        {"type": "text", "text": system_message, "cache_control": {"type": "ephemeral"}},
    ],
    messages=conversation_history.get_turns(),
)
```